**The lowest-precedence place to enable a plugin**

One source of `enabledPlugins` entries in Claude Code loses to all the other five, lasts for a single session, and may be skipped until trust for its directory has been saved. That source is the pair of files `.claude/settings.json` and `.claude/settings.local.json` inside a directory you supply through the `--add-dir` flag. If your user settings mention the same plugin id, for example, the user value is the one that applies.